A shop owner in Japan assumes he must write his app requirements in English to avoid using up too much of an AI tool's allowance. ChatAndBuild, a no-code app development platform built on the Claude Platform, reported the opposite. Tokens are the units of text that a language model processes, and ChatAndBuild found that users working in dense languages like Japanese could express complex application requirements in 40-60% fewer tokens than the English equivalents. CEO Christel Buchanan gave an example in Anthropic's case study: "What takes 200 tokens to describe in English might only require 80-100 tokens in Japanese due to the language's information density." This is ChatAndBuild's own finding, and the case study does not name the Claude model version involved.